Capping how much can be lost and making each task cheaper are separate goals on Claude Platform. Cheaper tasks come from task budgets, a beta feature on some current models that lets the model pace itself against a visible allowance. Limiting damage is the job of two other controls, which leave cost per task unchanged. For a hard stop in dollars on a session, use a Managed Agents session budget; for a last line of protection over an entire workspace, use a workspace spend limit.